Amara runs the build systems for a university research lab. She would like Claude to help on the lab's pull requests, but she prefers to supply a GitHub credential herself and would rather not depend on an additional app. She wonders whether that rules the tool out.

It does not. The Claude Code GitHub Action (anthropics/claude-code-action) authenticates through the Claude GitHub app by default, and that route needs the `id-token: write` permission in the workflow, because the app requires the OIDC token to function. The app is optional, however. Anyone who doesn't wish to use it can provide a `github_token` input to the action, and Claude operates with that token.

Amara therefore sets `github_token` among the action's inputs in her workflow. The action's FAQ points to the Claude Code permissions documentation for more detail.